Facing a blank editor, Daniel, a solo developer building a gym-booking assistant, has decided to move his class-scheduling helper into the main agent but doesn't know what file format to begin with for its instructions or its actions.

Anthropic's single-agent-loop-kit supplies starting points in its fold step, which turns a subagent into a skill (instructions the main agent loads when relevant) plus tools the main agent calls directly. A new skill starts from `templates/skill-template.md`, and `/skill-creator` can draft and check it. Each new tool starts from `templates/tool_spec.md`.

For Daniel that means one skill begun from the skill template, holding the scheduling procedure, and a separate copy of the tool template for every tool he builds, such as one for booking a class and another for cancelling one. The kit is a reference implementation that is not maintained and does not accept contributions.